An accounting startup extracts invoice fields into a fixed format with Claude Opus 4.7. Its founder picked the top setting, assuming it could only help. The bill climbed sharply, accuracy barely moved, and the model deliberates at length over obvious fields.

That top setting is `max` effort, set through `output_config.effort` on the Claude Messages API to control token spending. On Claude Opus 4.7 it should be reserved for frontier problems. For most workloads it adds significant cost for relatively small quality gains, and on some structured-output or less intelligence-sensitive tasks it can lead to overthinking.

Invoice extraction is an average workflow, so `medium` is the level to test, since it aims for good results at reduced cost. The startup's more advanced feature, which explains discrepancies between ledgers, fits `high`. That level is often the best balance of quality and token efficiency on Claude Opus 4.7.